**What to set up before running the MCP Inspector**

A developer preparing to test an MCP server's tools with the MCP Inspector has no separate Inspector installation to perform. What has to be present is Node.js, in a version recent enough to match what the Inspector's documentation lists. Downloading and launching then happen together in a single command, shown here for a Python server:

```bash
npx @modelcontextprotocol/inspector python path/to/server.py
```

The command that does both jobs is `npx`, which is included with Node.js.